**Code review: frontmatter of a shared Claude Code skill**

The pull request adds this frontmatter to a skill's `SKILL.md` file:

```yaml
---
name: release-notes
description: Background on our release history and team habits. Also drafts release notes.
when_to_use: Requests such as "write the changelog"
hooks: PreToolUse
metadata: catalog-entry-12
license: MIT
compatibility: Requires git
---
```

**`description` and `when_to_use`.** Claude Code appends `when_to_use` (trigger phrases, example requests) to `description` in its skill listing and truncates the joined text at 1,536 characters to limit context usage. This draft is far below the cap, but the main purpose comes second. Move "Drafts release notes" to the start so it survives if the text grows.

**`hooks`.** An event name on its own is the wrong shape. The field holds hook definitions as a YAML map, with event names such as `PreToolUse` as the keys. Put the definition under that key or remove the line.

**`metadata`.** Claude Code drops a `metadata` value that isn't a map, so this string is discarded. Rewrite it as key-value data:

```yaml
metadata:
  catalog: entry-12
```

The map is free-form and exists for our own tooling to read, for example entitlement or catalog fields; Claude Code does nothing with its contents. Avoid keys that repeat frontmatter field names, such as `paths`.

**`license` and `compatibility`.** Both are fine. They belong to the Agent Skills spec, the open standard that Claude Code skills follow. `license` names the license covering the skill. `compatibility` states environment requirements, such as intended products or system prerequisites, in up to 500 characters. Claude Code accepts both and acts on neither, so "Requires git" will not trigger a check for git.